A maintenance supervisor keeps work orders in a maintenance system that Claude for Manufacturing did not test during setup, and he asks whether the maker of that system offers a way in.

The connector options step of the plugin's `onboarding` skill starts by looking up the system's row in `reference/known-systems.md`, a registry file in the `custom-connector` skill. When the row sits under "Vendor-published MCP — add via custom-connector", the step tells Claude to say that a vendor-published MCP exists, to give its address as the row states it, and to name `custom-connector` as the route. Claude is to quote the row's notes and add nothing of its own. The step's sample output shows Limble CMMS this way, with the next step: Say "connect Limble" when a Limble Super User is available.